Two descriptions of the same record live in a museum's PHP booking system: a `GroupVisit` class and a hand-written list of its fields that gets pasted into Claude's prompt. They drift apart whenever someone adds a property.

Structured outputs on Claude Platform remove the second copy. The Claude PHP SDK reads the class's PHP 8 property types, derives a JSON schema from them, and transforms it. Two things must be on the class: the interface `Anthropic\Lib\Contracts\StructuredOutputModel` and the trait `Anthropic\Lib\Concerns\StructuredOutputModelTrait`.

```php
use Anthropic\Lib\Concerns\StructuredOutputModelTrait;
use Anthropic\Lib\Contracts\StructuredOutputModel;

class GroupVisit implements StructuredOutputModel
{
    use StructuredOutputModelTrait;

    public string $school_name;
    public bool $guide_requested;
}
```

The call to `$client->messages->create()` then takes `outputConfig: ['format' => GroupVisit::class]`, with a model such as `claude-opus-5-6`. The result comes from `$message->parsedOutput()`, which returns `null` or an error array if parsing fails, so an `instanceof` check comes before any field access.